# Decision guide: choices when following the Zoom Video SDK Session Join Pattern on Linux

The Session Join Pattern guide in the partner-built Zoom plugin (Anthropic's knowledge-work-plugins repository) involves a few choices that depend on the deployment.

**Is the Linux machine headless?** If so, the guide adds an audio step: install `pulseaudio`, and create `~/.config/zoomus.conf` with this content:

```
[General]
system.audio.type=default
```

**Should the client join as host or as participant?** The JWT, the signed token used to join a session, carries a `role_type` claim in which 1 stands for host and 0 for participant. Both generator functions in the guide default to 1. A client meant to join as an ordinary participant has to pass 0 explicitly:

```python
jwt_token = generate_video_sdk_jwt(SDK_KEY, SDK_SECRET, SESSION_NAME, role_type=0)
```

**Does the token need `session_key` or `user_identity`?** Only the Python example supports these optional claims. Its function is declared as follows:

```python
def generate_video_sdk_jwt(sdk_key, sdk_secret, session_name, role_type=1, session_key="", user_identity=""):
```

Either claim is added only if its argument is non-empty, and the token is then signed with `jwt.encode(payload, sdk_secret, algorithm="HS256")`.

**Is the project written in JavaScript?** The Node.js example relies on the `jsonwebtoken` package and defines `generateVideoSDKJWT(sdkKey, sdkSecret, sessionName, roleType = 1)`. It calculates the issued-at time as `Math.floor(Date.now() / 1000) - 30` and returns `jwt.sign(payload, sdkSecret)`. As written, it takes neither a session key nor a user identity. The guide calls it like this for a host token:

```javascript
const jwtToken = generateVideoSDKJWT(SDK_KEY, SDK_SECRET, SESSION_NAME, 1);
```